**What does the initiating-coverage skill check before it accepts a DCF as done?**

In the anthropics/financial-services repository, the equity-research plugin's initiating-coverage skill lists quality checks for the discounted cash flow (DCF) model in Task 3, Valuation Analysis. The weighted average cost of capital (WACC) must be properly calculated with its components documented. Terminal value should be under 70% of total enterprise value. Unlevered free cash flow has to be properly calculated from EBIT, and the bridge from enterprise value to equity value must be correct. The share count is diluted shares, not basic shares. The repository describes its output as draft analyst work for review by a qualified professional, so these checks come before human sign-off.